A woman who founded a regional plumbing supply company clears about $4 million in profit a year and is ready to retire. She wants professional help selling the business, but she suspects it is too small for a large bank to care about.

Businesses of her size are the market OffDeal serves. OffDeal is an AI-native investment bank in North America that helps founder-led businesses sell their companies. It pairs bankers with software engineers to bring full-service mergers and acquisitions (M&A) advisory to businesses making $1 to $20 million in annual profit. Anthropic's case study on OffDeal describes that band as the largest segment of the market by deal count but historically the least served. At $4 million in profit, her company falls inside the range. OffDeal's AI work runs through Archie, its agent built on the Claude Agent SDK.